**Q: Do my repo's git hooks fire when Claude Code's `/ship` commits and pushes?**

For `/ship`'s own commit and push, yes: git hooks in the repository's hooks folder run. Claude Code runs `/ship`'s commit, push, and pull request commands itself, outside the sandbox.

The watch that follows, Claude's ongoing work on the pull request, is different. When Claude acts without a message from you, it writes its git fetches, merges, commits, and pushes in this form:

```text
git -c core.hooksPath=/dev/null push
```

On native Windows, the form is:

```text
git -c core.hooksPath=//./NUL push
```

The repository's git hooks don't run for those commands on those turns, so don't count on them to check what Claude pushes then.